While reviewing a teammate's change, Fatima notices that one agent's configuration has an empty list of helpers and another omits the list entirely. She works on logistics software built on Claude Managed Agents and asks whether the two behave differently.

They do not. The field is `predefined_agents`, an optional array in the workflows configuration of the beta Agents API. It names the predefined agents, which are saved agents, that a workflow run's plan can use; the plan is the program that the agent writes for the run. The array defaults to null, and null and an empty list both mean no predefined agents. These two values are therefore equivalent:

```json
{"type": "enabled", "predefined_agents": null}
```

```json
{"type": "enabled", "predefined_agents": []}
```

When her team does fill the array, it can hold at most 20 entries.